After its maintainers moved tool execution to their own build box, a changelog-writing agent for an open-source mobile app stopped starting. Session creation returns a 400:

```text
Environment env_... is a self-hosted environment. `resources` are not supported with self-hosted environments.
```

The request attaches the project's repository and a memory store, and the message doesn't say which one is at fault.

In Claude Managed Agents (beta), self-hosted sandboxes accept a single resource type, `memory_store`. A session containing a `file` or `github_repository` resource is rejected with this error, which speaks of `resources` in general without naming the type. The maintainers should remove the `github_repository` entry and can keep the memory store.

Putting the job on a timer doesn't change anything: scheduled deployments that target a self-hosted environment are held to the same rule.